# Least privilege in the Docker Compose stack of a Claude Enterprise MCP tunnel

The reference stack has three services: `setup`, `mcp-proxy` and `tunnel-client`. It limits them at three levels.

**The process.** One YAML anchor defines the restrictions, and each service merges it with `<<: *hardening`:

```yaml
x-hardening: &hardening
  user: "65532:65532"
  read_only: true
  security_opt:
    - no-new-privileges:true
  cap_drop:
    - ALL
  logging:
    options:
      max-size: "10m"
      max-file: "3"
```

The host's `data` directory belongs to the same user and group, because it is created with `sudo install -d -m 0700 -o 65532 -g 65532 data`.

**The files.** Only `setup` mounts all of `./data`, at `/data`. It runs `init` with `--output=dir:/data`, `--api-url=https://api.anthropic.com`, `--transport=relay`, `--skip-token` and `--register-ca`, and it takes `--tunnel-id` and `--tunnel-domain` from `.env`. The proxy must read neither the certificate authority (CA) key nor the connect token, so it receives three single files and nothing more: `./config/mcp-proxy.yaml` as `/etc/mcp-gateway/config.yaml`, `./data/tls.crt` as `/data/tls.crt`, and `./data/tls.key` as `/data/tls.key`.

**Access to the proxy.** `mcp-proxy` does not authenticate whoever calls it. Any process that can reach it can also reach the MCP servers behind it, so the operator has to keep other processes away. The Compose file stays free of `ports` entries, other containers stay off the Docker network that Compose creates, and the set of people who can run processes on the host is limited.